**Managing device profiles in Zoom Rooms**

Creating a Zoom Rooms device profile maps to the granular OAuth scope `zoom_rooms:write:device_profile`. Fetching one maps to `zoom_rooms:read:device_profile`, modifying one to `zoom_rooms:update:device_profile`, and removing one to `zoom_rooms:delete:device_profile`. Retrieving the whole list has its own scope, `zoom_rooms:read:list_device_profiles`. A level suffix completes each string, and both levels are listed for all five:

```text
zoom_rooms:read:list_device_profiles:admin
zoom_rooms:read:list_device_profiles:master
```

These are the scopes that `granular-scopes.md`, an OAuth reference in the Zoom plugin of Anthropic's knowledge-work-plugins repository, gives for the Create, Get, Update, Delete and List device profile endpoints.